**Sanity connector: tool inventory**

The Sanity connector in the Claude marketplace lists 24 tools. Judged by their names, they cover documents (such as `get_document` and `publish_documents`), schemas (`deploy_schema`, `get_schema`), projects (`create_project`, `list_projects`), datasets (`create_dataset`, `list_datasets`), rules (`get_sanity_rules`, `list_sanity_rules`) and documentation (`read_docs`). The listing presents them alphabetically, from `add_cors_origin` to `read_docs`.